Interleaved thinking, which is Claude's reasoning between tool calls, is part of adaptive thinking on Claude Platform. Because of that relationship, Claude itself determines when a tool result needs more thought. A thinking block is therefore possible after any result in a tool loop but is not promised after every one. In the Messages API, adaptive thinking is written as `thinking={"type": "adaptive"}` with optional settings such as `display`.